To see where a chart's figures came from, a user can look at the query displayed with it. Showing the query behind each chart is part of Claude Dashboards, which Anthropic released in beta on October 8, 2026, and which has Claude build dashboards from a connected data platform and keep them current as the data changes.